**Self-test: the Access Transparency transparency log**

Four questions cover the beta transparency log that Anthropic maintains for organizations with Access Transparency enabled. It is an append-only record of events, read through the Compliance API, and each new event becomes a leaf of a Merkle tree. Answer before reading the solution.

**1. A parent organization has five children, and four are enrolled. Which logs can the parent-organization key read?**

*Solution.* It can read the logs of the four enrolled children. Each request identifies the child with the `organization_id` parameter. The fifth child is outside the key's reach because it is not enrolled.

**2. The parent saved a checkpoint, the signed statement that commits to all entries so far, while verifying one child. How many of the four children can use it as a starting point?**

*Solution.* Only one can. A saved checkpoint belongs to the log that it came from, so four verified children require four saved checkpoints.

**3. True or false: a single RFC describes both how a leaf's JSON is canonicalized and how the tree is hashed.**

*Solution.* False. Leaves use the JSON Canonicalization Scheme of RFC 8785. The Merkle tree and the algorithms for inclusion and consistency proofs come from RFC 9162.

**4. A developer has read C2SP tlog-tiles (https://c2sp.org/tlog-tiles). Which other specification completes the wire formats?**

*Solution.* The missing one is C2SP signed note (https://c2sp.org/signed-note). The pair defines the formats of the log's tiles, entry bundles, and checkpoints.